**Our deploy role is called `anthropic-efs-deployer` and gets refused by the EFS bucket. It's in our own account, so shouldn't it be fine?**

Being in the same AWS account isn't enough; the name is the problem. The bucket policy in the Enterprise Frontier Safeguards (EFS) CloudFormation template has two Deny statements for `s3:*`. `OnlyThisStacksAnthropicRoles` refuses IAM roles named `anthropic-efs-*`, and `NoAnthropicRoleUnderAPath` refuses roles with such a name that sit under an IAM path.

Only one group escapes: roles in the bucket's own account, with no path, whose names match `anthropic-efs-${RoleDigest}-*`. `RoleDigest` is the 20-character stack parameter that makes the stack's role names its own. `anthropic-efs-deployer` doesn't fit that pattern, so it is denied. For any role of yours that needs the bucket, keep `anthropic-efs-` out of both its name and its path.